**Deleting a critical path is not always auto-approved**

When Claude tries to remove a location that Claude Code recognizes as a critical path, you may see a prompt or a block even though sandbox auto-allow is turned on. Auto-allow is the Bash sandboxing mode that lets the majority of sandboxed Bash commands proceed without asking you. The deletion exception concerns a top-level command, and the two commands it names are `rm` and `rmdir`.